Integration & Synthesis and Meta-Framework are the last two of the nine skills in scientific-problem-selection, a skill in Anthropic's Bio-Research plugin. Integration & Synthesis is Skill 8: it synthesizes the work into a coherent plan and produces a Project Communication Package in 3-5 days. Meta-Framework is Skill 9: it orchestrates the complete workflow and produces a Complete Project Package in 1-6 weeks.